**Two kinds of user message, and why the prompt cache cares**

In a Claude API conversation with tools, the user role carries two different things: what a person writes, and the `tool_result` that your code returns after a `tool_use`. For models that keep thinking only for the turn in progress, that distinction decides the fate of earlier thinking blocks. Those models are Claude Haiku 4.5 and, on platforms that still serve them, Claude Sonnet 4.5, Claude Opus 4.1, Claude Opus 4, and Claude Sonnet 4.

A tool result continues the turn. However many rounds a tool loop takes on Claude Haiku 4.5, the thinking from that turn stays in context. Any other user message has the opposite effect and removes all the thinking that came before it.

```text
User:      What's the weather in Paris?
Assistant: [thinking 1] [tool_use]
User:      [tool_result, cache breakpoint]
Assistant: [thinking 2] [text]
User:      [text, cache breakpoint]
```

Line three leaves thinking 1 alone. Line five is ordinary text, and it is the reason that thinking 1 and thinking 2 both disappear from the processed request.

The consequence for prompt caching follows from how thinking is cached. A thinking block can't have `cache_control`, so it is stored within the content that precedes a later cache breakpoint. Here, the content cached at line three included thinking 1. After the strip, the history differs from line two onward, and the breakpoint on the `tool_result` can't shield it. The messages cache misses from the first thinking block, not from the last one, while tools and the system prompt remain cached.

Interleaved thinking places blocks between tool calls, so a strip can invalidate more of the cache.